"Mother denied prior MI" carries three pieces of context at once: the finding is negated, it lies in the past, and it concerns a relative. All three are kept in this coding:

```
{presence: absent, temporality: historical, experiencer: family_member}
```

No rule has to decide which piece of context takes precedence, and none is lost, because each sits on its own independent axis. The example comes from the assertion-classes reference of clinical-note-extract, a skill in the healthcare plugin of Anthropic's anthropics/healthcare repository.